**Upgrading self-hosted Claude Managed Agents from 0.14.0. Which release-specific config problems stop the server from booting at all?**

Two come from releases this old, and a 0.14.0 deployment is exposed to both.

The first is a setting to delete. If you have `inference.attribution` or its environment form, `CMA_INFERENCE__ATTRIBUTION`, remove it. This affects upgrades from 0.15.0 or earlier.

The second is a setting to add. Releases after 0.14.0 need an encryption key to start, so set `CMA_STORE__CREDENTIALS_ENCRYPTION_KEY`, which is one of the database settings. If you had no key before, stored credentials don't work until you run `cma-server reseal` after the upgrade.

These aren't the only startup blockers on the way to 0.20.0. Later releases add others, such as an `issuer_url` that starts with `http://`.